# Five misconceptions about undocumented parameters and endpoints in the Anthropic PHP SDK

**"If the method has no argument for it, it can't be sent."** Any endpoint of the Claude API can receive extra values through `Anthropic\RequestOptions`:

```php
$message = $client->messages->create(
    maxTokens: 1024,
    messages: [['role' => 'user', 'content' => 'Hello, Claude']],
    model: 'claude-opus-5-6',
    requestOptions: RequestOptions::with(
        extraQueryParams: ['my_query_parameter' => 'value'],
        extraBodyParams: ['my_body_parameter' => 'value'],
        extraHeaders: ['my-header' => 'value'],
    ),
);
```

**"Keys follow PHP argument names."** They follow the API. The named argument is `maxTokens`, but the key in an extra array is `max_tokens`.

**"Extra values get merged with documented ones."** A key in `extraBodyParams` that matches a documented parameter displaces all of it, nested values included. For the query string the rule is to avoid the overlap: each query parameter is set either as a documented parameter or in `extraQueryParams`, never both.

**"`extraHeaders` controls every header."** It does override matching headers, even the SDK's defaults, but some are exceptions. When the client obtains its token from a CLI sign-in or from Workload Identity Federation, for example, `Authorization` is written by the SDK. To enable betas, pass the `betas` parameter of a beta method instead of an `anthropic-beta` header.

**"An endpoint without a method needs a separate HTTP client."** `$client->request` reaches arbitrary paths and keeps authentication, retries and the other client features:

```php
$response = $client->request(
    method: 'post',
    path: '/undocumented/endpoint',
    query: ['dog' => 'woof'],
    headers: ['useful-header' => 'interesting-value'],
    body: ['hello' => 'world']
);
```

The split is simple to remember: an unknown parameter on a known method goes in `requestOptions`, and an unknown endpoint goes through `request`.